**A customer's Billing member can't remove the cap yet**

When a customer's Billing member tries to remove the monthly spend cap on a Linked billing app and can't, the app's status may explain it. Removal in the Claude Console isn't possible for an app in testing, in review, or not approved, and that holds equally for Admin members. The person linking meets the matching restriction on the approval page. After the app is live, removal works, and the approval page shows **Continue without a limit**. Linked billing is in beta under Claude Platform OAuth.